**I passed a tool to `messages.create`, so why didn't my code run?**

I expected the Anthropic Ruby SDK to execute my tool once I put it in `tools:`. Instead I just got a message back.

**Answer:** With `client.messages.create` you are doing manual tool handling, so execution is your job. Check whether `message.stop_reason == :tool_use`, pull out the `ToolUseBlock`, run your logic, and send a `tool_result` back to continue the conversation.

```ruby
message = client.messages.create(
  model: "claude-sonnet-5-6",
  max_tokens: 1024,
  messages: [user_message],
  tools: [GetWeather.new]
)

if message.stop_reason == :tool_use
  tool = message.content.grep(Anthropic::Models::ToolUseBlock).first
  # Execute your tool logic here
  # Then send tool_result back to continue conversation
end
```

`GetWeather` is your `Anthropic::BaseTool` subclass, and `user_message` is the user's message. For automatic execution, use the beta tool runner, `client.beta.messages.tool_runner`.